Code running in Claude Code's sandbox may need to decode a JSON Web Token held in an environment variable, even though the real token is being masked. Claude Code can supply a fake token with valid structure in its place, after checking that the entire value really is a JWT. Watch the failure case: when that check doesn't pass, the sandboxed command gets the unmasked value and a warning is issued. This behavior comes from `"decode": "jwt"` on a `mask` entry in `sandbox.credentials.envVars`.